**Steering local Claude Code work from a phone or browser**

When a task is underway in Claude Code on your computer and you want to direct it from somewhere else, you can start or drive the session through the Claude mobile app or claude.ai/code. Claude itself stays on your machine, whether that's in the CLI, Desktop, or VS Code. Running `claude remote-control` or `/remote-control` sets this up. You need a Pro, Max, Ultra, Team, or Enterprise plan rather than an API key, and Team and Enterprise organizations need an Owner to switch it on first. The feature is named Remote Control.